Kofi runs systems for a university lab. The vendor of the lab's data service won't let applications enroll themselves: someone has to create an app entry by hand before anyone can log in from Claude Desktop. The vendor does accept apps that have no secret.

The setting that fits is **Bring your own client**, in the **OAuth** menu of the Claude Desktop managed MCP server (Enterprise Admin Console, **Connectors** page under **Desktop 3P**). It is for an identity provider, the vendor's OAuth service, that requires a registered client and has no dynamic client registration.

Kofi registers a public OAuth client at the identity provider, of the native or desktop application type, with no secret and this redirect URI:

```
http://127.0.0.1:53280/callback
```

He then enters that registration's client ID in **Client ID**, the only field this case needs.